**Questions from MCP client and transport authors about SEP-2260**

SEP-2260, a Final Model Context Protocol (MCP) proposal created on 2026-02-16, ties certain server-to-client requests to an originating client request. These answers describe the design as accepted; the current MCP specification is authoritative for later changes.

*Does a client have to change?*
No changes are required. A client should already handle sampling requests (the server wants LLM assistance) and elicitation requests (the server wants more user input) in the context of its own outbound requests. A client that supports out-of-band requests today may be able to simplify its implementation.

*How should a client answer a request that belongs to none of its outbound requests?*
It SHOULD respond with a `-32602` (Invalid Params) error.

*What can arrive on the standalone SSE stream that a Streamable HTTP client opens with GET?*
The server MAY send JSON-RPC notifications and pings there. Before SEP-2260 the rule permitted requests and notifications. Messages on this stream SHOULD be unrelated to any client request that is running concurrently.

*Which requests are barred from that stream?*
A server MUST NOT send `roots/list`, `sampling/createMessage` or `elicitation/create` on a standalone stream. The association requirement does not apply to `ping`.

*What may a new transport assume?*
Future transport implementations can rely on sampling and elicitation occurring only inside the scope of a client-initiated request. Support for arbitrary server-initiated request/response flows on standalone channels is unnecessary. Correlating requests and managing their lifecycle are simpler as a result.